**I tried using my Mac from my phone in Claude Duet, and Claude asked to limit the chat to trusted devices. I can reverse that later, can't I?**

You can't, because the limit can't be undone. Claude asks for it the first time you use your Mac from your phone, and you should sign in again if prompted.

To keep using that chat, verify each device every 18 hours with your face, fingerprint, or passkey, or by signing in again. Some features, such as routines, work differently in that chat, so consider which chat you're in before you accept.